Custom tools in Claude Managed Agents are tools that the developer's own application runs. The exchange is driven by events. First the agent emits an `agent.custom_tool_use` event. The application then reads the `evaluated_permission` on that event. If the call is allowed, the application runs the tool and sends back a `user.custom_tool_result` event carrying the result.